A school-timetable assistant gets no traffic on weekends. Its reporting script expects seven daily Claude usage rows per week, receives five, and pairs Monday's tokens with Saturday's label.

The Usage and Cost Analytics API (beta, header `anthropic-beta: analytics-usage-cost-2026-08-24`) omits any time bucket that has no usage or cost instead of returning a zero. The script should match rows to dates by `starting_at`, not by position. In the Python SDK:

```python
import anthropic

client = anthropic.Anthropic()

rows = client.beta.organization.analytics.usage.list(
    starting_at="2026-09-01T00:00:00Z",
    ending_at="2026-09-08T00:00:00Z",
    time_bucket_width="1d",
    order_by="time",
)

tokens_by_day = {row.starting_at: row.usage.total_tokens for row in rows}
```

Gaps need care at the recent end of the range. A recent bucket can be absent simply because its data hasn't arrived yet, so the script should show it as pending and query again later before recording a zero.